**The extract-and-copy command for a Compose upgrade**

This command unpacks a new release of self-hosted Claude Managed Agents and copies your settings to it:

```bash
releases="<directory>"
tar -xzf "$releases/<archive>.tar.gz" -C "$releases" &&
sh "$releases/<archive>/compose/keep-names.sh" && cp .env compose.config.yaml "$releases/<archive>/compose/"
```

Run it from the old stack's Compose directory while that stack is running. `<directory>` is the full path that holds the archive, and `<archive>` is its file name without `.tar.gz`. The `keep-names.sh` step writes your database and volume names into `.env`, which lets the new stack find your data. Resolve any command error before editing the new files.